On some mornings Lucía's agent service fails to launch Claude, and her on-call alert says only that an error occurred. She wants the log to say why.

Her service uses `startup()` from the TypeScript Agent SDK. Its promise resolves to a `WarmQuery`, a handle that takes a prompt later, once the Claude Code subprocess has spawned and completed its initialize handshake. When the promise rejects, she should check the error for a `startupFailureReason` property, which holds a `startup_failure_reason` value.

```typescript
try {
  const warm = await startup();
} catch (error) {
  console.error((error as any).startupFailureReason, error);
}
```

The property is untyped, which explains the cast. It requires Agent SDK v0.3.312 or later, so Lucía confirms her installed version before she builds the alert on it.